Preparing a quarterly review of factory procedures, a quality lead wants to find a given procedure, see where it sits among the others, and learn what changed lately. He asks which capabilities the Within plugin in the Claude marketplace offers for that work.

Within connects to a user's Within workspace to query an organization's processes, and nine of its listed tools concern processes. Grouped by the words in their names, they are:

- Search and details: `search_processes`, `get_process_details`, `query_process_details`
- Hierarchy: `get_process_hierarchy`, `query_process_hierarchy`, `get_hierarchy_node_details`
- Observations: `get_process_observations`, `get_observation_citation`
- Changes: `get_recent_process_changes`

Going by those names, the search, hierarchy and changes groups line up with the lead's three needs. Both details and hierarchy appear in a `get_` form and a `query_` form.